The customer-inquiry-intake skill in Anthropic's Claude for Manufacturing plugin gives Claude a short rule for the bid/no-bid step on an RFQ: "Recommend with reasoning. Never decide." The reason is a limit on what the skill can see. It does not know about the relationship with the customer, and it does not know the strategic reason a plant might have for taking a marginal job.